**Can a Claude Managed Agents agent use tools that live in some outside service?**

*I've built an agent with Claude Managed Agents, and now I want it to reach our issue tracker and a couple of other systems. Is there a standard way to plug those in?*

Yes, through the MCP connector. Claude Managed Agents (in beta) can connect agents to servers that speak the Model Context Protocol (MCP), a standardized protocol for exposing capabilities to an agent. Once a server is connected, the agent gains access to the external tools, data sources, and services behind it. You name each server and its URL in the agent's `mcp_servers` array, then add a matching `mcp_toolset` entry to `tools`. On Amazon Bedrock, AgentCore Gateways take the place of server URLs.